**Which getter serves which feature in the Zoom Video SDK for Linux**

Each feature of the Zoom Video SDK for Linux has its own accessor. Audio, video and sharing use `getAudioHelper`, `getVideoHelper` and `getShareHelper`. Chat uses `getChatHelper` and recording uses `getRecordingHelper`. Live streaming and live transcription use `getLiveStreamHelper` and `getLiveTranscriptionHelper`. The command channel, `IZoomVideoSDKCmdChannel`, comes from `getCmdChannel`. Phone, CRC, whiteboard and sub-session features use `getPhoneHelper`, `getCRCHelper`, `getWhiteboardHelper` and `getSubSessionHelper`. The Zoom plugin's video-sdk skill shows all twelve on the `IZoomVideoSDK` singleton.

```cpp
IZoomVideoSDKChatHelper* chat = video_sdk_obj->getChatHelper();
```